**No Kubernetes here, just systemd. What's the equivalent of the spiffe-helper sidecar for SWA and the Claude API?**

On VMs and bare metal, it's a system service that runs `spiffe-helper -config helper.conf` as the same user as your workload. spiffe-helper fetches the JWT-SVID token from the Idira Secure Workload Access (SWA) Agent and writes it under `cert_dir`, where the Anthropic SDK reads it for Workload Identity Federation.

Make `cert_dir` (`/run/swa-agent/anthropic`) a tmpfs directory so the token stays off disk. Because a reboot clears tmpfs, the service has to create the directory whenever it starts. In systemd, set:

```text
RuntimeDirectory=swa-agent/anthropic
RuntimeDirectoryMode=0700
```

Afterward, check that the workload can read the `token` file. Only your workload should have read access, because any reader can call the Claude API as it.